Before a birdwatching field guide for iPhone goes public, its developer wonders whether an API key is the only way to prove who is calling Claude. It is one of several. Claude Platform's authentication options include CLI sign-in, Workload Identity Federation, App Attest, and API keys.

For an iOS or macOS app that calls the Claude API at `api.anthropic.com` directly from the device, App Attest fits: Apple's service proves that each installation is a genuine, unmodified build, and Anthropic issues a 1-hour token billed to the workspace. No API key ships, and no proxy is needed. The developer registers the app in the Claude Console and passes the resulting client ID to `.appAttest(clientID:)` in the Claude for Foundation Models Swift package, which is in beta and requires the OS 27 betas.

An API key remains the choice in the Simulator, which cannot perform App Attest.